Because every employee's OneDrive folder sits at a different path, Rosa, a Windows administrator at an architecture studio, wrote a script that generated a separate list of permitted folders for each person. Staff still had to pick the folder by hand for every new task.

Claude Desktop v1.14271.0 (2026-06-18) made the script unnecessary on third-party (3P) deployments. It added `~` and environment variable expansion, such as `%APPDATA%` and `%OneDriveCommercial%`, to the `allowedWorkspaceFolders` setting, so folder paths can vary per user. Rosa can write one path that uses `%OneDriveCommercial%` and share it across the studio.

The same release added a per-folder pre-select option to `allowedWorkspaceFolders`. With it, an administrator-configured folder can appear as a ready chip when users start a new task. The release also removed the "Create workspace folder?" prompt for administrator-configured folders.